Someone who would rather avoid the terminal can still install and run Claude Code by working in a graphical interface. On Linux the installation goes through apt, while macOS and Windows users download the app and need no command-line setup before they start coding. The product that offers this is the Claude Code Desktop app.